An operations analyst at a property management company is chaining agents to handle maintenance requests. Some branches are simple, such as whether the previous step succeeded. Others depend on reading what the tenant actually wrote. He wonders whether code or a model should pick the next step.

According to Anthropic's "Building Effective AI Agents" guide, sequential workflows, which move agents along defined execution paths, can use either. Software-defined decision points apply conditional logic based on task outcomes or system state changes. AI-driven routing lets models decide the application's control flow from intermediate results and contextual factors. The guide says this hybrid approach allows for both the reliability of predetermined paths and the flexibility to adapt based on content analysis or dynamic conditions. The analyst could use conditional logic for the success check and model routing for the tenant's message.